A moving company's quoting agent has been live for a year, and the owner now wants a dispatcher to approve its actions. The agent runs on Claude Managed Agents, in beta on Amazon Bedrock, where requiring approval on an existing agent takes five steps:

1. Read the agent and update it with the permission policy `{"type": "always_ask"}` on the toolset and on each `configs` entry showing another policy. Resend everything in `tools` worth keeping, since updates replace it.
2. Read it back, and update any entry still showing another policy, again resending `tools`.
3. Update any coordinator, an agent that lists this one, to name the new version. Send its whole agent list with the other entries' `version` values.
4. Check how sessions start; those naming an older version or overriding tools are unaffected.
5. Archive existing sessions of the agent or its coordinator, and start new ones.